**Comparison: the `web_search` and `write` tool configs**

In the Anthropic Terraform provider (public beta), the `anthropic_beta_bedrock_agent` data source reads a Managed Agents agent on Amazon Bedrock. Per-tool settings appear under `tools.agent_toolset_20260401.configs`. The `web_search` block there has five read-only attributes, and the `write` block has two.

| Attribute | `web_search` | `write` |
|---|---|---|
| `enabled` | Boolean | Boolean |
| `permission_policy` | Attributes | Attributes |
| `allowed_domains` | List of String | not present |
| `blocked_domains` | List of String | not present |
| `user_location` | Attributes | not present |

**What the two blocks share.** Each has an `enabled` boolean and a `permission_policy`, which is the permission policy for tool execution. The policy has the same shape in both blocks, with three read-only nested attributes named `always_allow`, `always_ask` and `auto`.

**What only `web_search` has.** The search block adds two lists of strings, `allowed_domains` and `blocked_domains`. It also adds `user_location`, the approximate user location for search result localization. That nested block consists of four read-only strings:

- `city` holds a city name.
- `country` holds a two-letter ISO 3166-1 country code in uppercase.
- `region` holds a region or state name.
- `timezone` holds an IANA timezone identifier, for example "America/Los_Angeles".

The `write` block has no domain lists and no location, so `enabled` and `permission_policy` are its complete set of attributes.